**Connector permission levels on a Claude Enterprise custom role**

The Connectors tab of a custom role, found under Organization settings > Roles on Claude Enterprise plans, gives each connector a dropdown with four levels. "Always allow" makes every tool available and lets members set their own approval to "Always allow." "Needs approval" makes every tool available but has members confirm each call. "Blocked" hides the connector from members with the role. "Custom" sets each tool individually. The first three levels cover every tool on the connector at once. Role grants narrow within the organization-wide tool policy and can't widen past it.